`KeyError` is the first thing a car dealership's lead-reply service prints after its OpenAI Python SDK client is aimed at `https://api.anthropic.com/v1/` with `claude-opus-5-6`. The crash comes from a line that logs the account's maximum requests and maximum tokens from the response headers.

The Claude API's OpenAI SDK compatibility layer, which accepts calls from official OpenAI SDKs, does not send `x-ratelimit-limit-requests` or `x-ratelimit-limit-tokens`. Both ceilings are still reported, under names without the word `limit` in the middle: `x-ratelimit-requests` holds the request limit and `x-ratelimit-tokens` holds the token limit. With `headers` as the response's header mapping, the corrected helper is:

```python
def ceilings(headers):
    return headers["x-ratelimit-requests"], headers["x-ratelimit-tokens"]
```

The limits themselves are Anthropic's standard ones for the `/v1/messages` endpoint. Anthropic positions this layer primarily for evaluating models; the native Claude API is the recommended route for the full feature set.